**What does an OAuth credential for an MCP server look like?**

*Need a full example for a Claude Managed Agents vault, refresh token included.*

Add it to the vault (the credential store) with `client.beta.vaults.credentials.create(...)`, using auth type `mcp_oauth`. This example is for Notion's MCP server:

```json
{
  "display_name": "Notion (workspace-foo)",
  "auth": {
    "type": "mcp_oauth",
    "mcp_server_url": "https://mcp.notion.com/mcp",
    "access_token": "<current access token>",
    "expires_at": "2026-04-02T14:00:00Z",
    "refresh": {
      "refresh_token": "<refresh token>",
      "client_id": "<your OAuth client_id>",
      "token_endpoint": "https://api.notion.com/v1/oauth/token",
      "token_endpoint_auth": { "type": "none" }
    }
  }
}
```

`display_name` sits at the top level, and everything else goes under `auth`. The credential is keyed by `mcp_server_url`. The nested `refresh` object enables auto-refresh, and `{ "type": "none" }` marks a public OAuth client with no secret.